# How to allow a named host in a Claude Tag Bundle

A Bundle Domain is a record in a Claude Tag Bundle that allows or blocks requests in the sessions that can use that Bundle. These steps add an allowing one through the beta Claude API.

**1. Check that the traffic is in scope.** In an Anthropic-hosted environment, a Bundle Domain does not apply to Claude's fetch tool, and it does not apply to API requests and Git operations on GitHub.

**2. Decide which HTTP methods the sessions need.** The method type, `BetaClaudeTagBundleDomainMethod`, has seven values: `"GET"`, `"HEAD"`, `"POST"`, `"PUT"`, `"PATCH"`, `"DELETE"` and `"OPTIONS"`. Allowing a named host covers only three of them by default: `GET`, `HEAD` and `OPTIONS`.

**3. Account for the side effect on other methods.** An allow for a named host also stops other methods that only the environment allowed. If sessions send `POST` requests to that host and the environment alone permitted them, a default allow ends that access.

**4. Send the Create Bundle Domain request.**

```
POST /v1/organizations/claude_tag/bundles/{bundle_id}/domains
```

**5. Retry when the outcome is unclear.** After a timeout or a 5xx error, the same request can be sent again. If the Bundle Domain was stored, the repeated request returns 409.